**Q: To approve a paused Managed Agents tool call, I send back the `toolu_` ID, right? And one request per approval?**

Neither is right. In Claude Managed Agents, a call paused by the `always_ask` or `auto` permission policy is answered with a `user.tool_confirmation` event, and its `tool_use_id` must be the event ID, which looks like `sevt_...`. A `toolu_` ID is the wrong value. Take the ID from the event that triggered the pause: `agent.tool_use`, `agent.mcp_tool_use` or `agent.custom_tool_use`. Several confirmations can share one `events` request, such as these two events:

```json
{ "type": "user.tool_confirmation", "tool_use_id": "sevt_abc123", "result": "allow" }
{ "type": "user.tool_confirmation", "tool_use_id": "sevt_def456", "result": "deny", "deny_message": "Read .env.example instead" }
```